A language-learning flashcard app generates one example sentence per word. Its developer never asked Claude Sonnet 5 (`claude-sonnet-5`) to reason, yet `thinking` blocks turn up in responses, and he wants them gone.

Claude Sonnet 5 uses adaptive thinking, where Claude decides when and how much to think, whenever the Messages API request omits the `thinking` parameter. Turning it off takes an explicit value:

```json
"thinking": {"type": "disabled"}
```

His app can also fall back to other models, and the rule shifts with each. Claude Haiku 5.5 (`claude-haiku-5-5`) and Claude Opus 5 (`claude-opus-5`) also think by default and take the same `disabled` value, provided it is sent at `high` effort or below. Effort is the depth setting in `output_config`, for example `output_config: {"effort": "low"}`. Claude Sonnet 5.5 (`claude-sonnet-5-5`) must not receive this value, because `disabled` returns a 400 error there.